A DevOps contractor is preparing a container image that will execute Claude Code cloud sessions on her client's machines. She has been searching for a separate agent package to download and can't find one.

There is no separate package to look for. The runner, the process that executes sessions in a Claude Code self-hosted environment (public beta, Team and Enterprise plans), is part of the standard `claude` binary. Any of the standard install methods works, provided the result is Claude Code v2.1.224 or later. Earlier versions don't recognize the `self-hosted-runner` subcommand.

The image also needs Git 2.24 or newer. That is the floor for getting started, and some git options used in production deployments need newer versions, so she should check the requirement for each option before fixing the Git version.